**Q: After I reload skills in a TypeScript Agent SDK session, how do I get the updated list? Is there a separate type for skills that I need to handle?**

The list comes back from the call itself. `reloadSkills()` returns an `SDKControlReloadSkillsResponse`, whose single field, `skills`, lists the skills available once the reload has finished:

```typescript
type SDKControlReloadSkillsResponse = {
  skills: SlashCommand[];
};
```

You don't need a new element type. Every item uses the `SlashCommand` shape, the same one that `supportedCommands()` returns, so code that already handles the output of `supportedCommands()` can handle these entries too.

```typescript
// q is the Query object that query() returned
const { skills } = await q.reloadSkills();
```